**Use, revise, or start over**

Three outcomes are possible once a user has checked a draft from Claude: it gets used as is, it gets revised, or the work begins again. The choice follows a check that claims have sources, that missing details are marked with placeholders in brackets, and that no fact appears which the user didn't supply. A job posting, a board update, or any other draft can go through the same check. It is the review habit for Claude for Nonprofits, used in Claude Cowork.